The top-level `usage` fields of a Messages API response count executor tokens only when the request uses the advisor tool. That beta Claude API feature pairs an executor model, which does the task, with an advisor model, which supplies strategic guidance. Advisor tokens stay out of the top-level totals because their billing rate differs from the executor's. The full breakdown, one entry per iteration, is in `usage.iterations`, which is what cost-tracking logic should read.